More time with clients, a larger customer base and more services, including tax, estate, insurance and retirement planning, are the outcomes Anthropic says advisory practices can reach. Its claim rests on a condition: that Claude takes on administrative work such as preparing for meetings, drafting follow-ups and reviewing the pipeline. The product Anthropic makes this claim for is Claude for Financial Advisors.